Header or body: which one carries a beta name when Claude is called on Amazon Bedrock's `bedrock-runtime` endpoint? The body does. Requests from the `ant` CLI and the Anthropic SDK go to Bedrock's InvokeModel API there, and that API takes no betas from a header. Python callers pass `betas=[...]` to `client.beta.messages.create` and let the SDK write the names into the request body, where InvokeModel reads them from an array named `anthropic_beta`.